A paralegal at an insurance broker checks a final rule against one named company policy, and every requirement comes back as already covered. He expects pages of identical findings.

The regulatory-legal plugin's `policy-diff` skill, in Anthropic's claude-for-legal repository, tells Claude to compress this case. If a final rule or NPRM (notice of proposed rulemaking) shows no gap against the named policy on every requirement, Claude skips the per-requirement analysis and writes one short paragraph. It says the regulation doesn't appear to require a change, cites the policy section that already covers the matter, and names the other policies the regulation actually touches, with a note to rerun `/regulatory-legal:policy-diff` against those. It adds when to review again: the next cycle, or a trigger such as the rule being finalized or amended.

The skill's reasoning: "A negative finding against the wrong target policy is a routing problem, not a compliance analysis."